**What a Claude Code Analytics API record represents**

The Claude Code Analytics API, part of the Admin API on the Claude API, reports daily Claude Code usage through `/v1/organizations/usage_report/claude_code`. Its unit of data is the record. A record does not stand for one person. It holds the metrics for one combination of dimension values, where a dimension is a field that describes who used Claude Code, when and in what setting.

Seven dimensions exist:

- `date`: a UTC timestamp in RFC 3339 format, such as `2025-09-08T00:00:00Z`.
- `actor`: the user or API key behind the Claude Code actions. A `user_actor` carries an `email_address`, and an `api_actor` carries an `api_key_name`.
- `organization_id`: the organization's UUID.
- `customer_type`: the kind of customer account, `api` or `subscription`.
- `terminal_type`: the terminal or environment in which Claude Code ran, for example `vscode`, `iTerm.app` or `tmux`.
- `subscription_type`: `enterprise` or `team`, or `null` when no subscription type was reported with the usage.
- `is_remote`: `true` for remote Claude Code sessions and `false` for local ones.

Consider a developer who works locally in `vscode` in the morning and in `tmux` in the afternoon. The two `terminal_type` values differ, so that day produces separate records for the same actor. The same split occurs between local and remote sessions. A person's or key's daily total is therefore the sum of all records that share that actor.

Scope is narrower than the value `subscription` might suggest. Whichever `customer_type` a record shows, it describes only usage that was authenticated against your Claude Console organization.